**`ANTHROPIC_API_KEY` versus `ANTHROPIC_ENVIRONMENT_KEY`**

`ANTHROPIC_API_KEY` and `ANTHROPIC_ENVIRONMENT_KEY` hold different credentials in a Claude Managed Agents self-hosted setup (beta) on the Claude API. The first is your Claude API key. It lives on your own machine, where it creates sessions and reads queue stats, and it must stay off the worker host because agent tool calls could read it. The second is the environment key, which authenticates the worker to its queue and is exported on the worker host:

```bash
export ANTHROPIC_ENVIRONMENT_KEY="sk-ant-oat01-..."
```